**Auto-generated PIN versus Bring Your Own PIN in the Zoom Cobrowse SDK**

Agents and customers in the Zoom Cobrowse SDK find each other through a PIN code. The get-started guide in the Zoom plugin (anthropics/knowledge-work-plugins) describes two ways to produce that code: Zoom generates it, or the developer's app supplies it through Bring Your Own PIN (BYOP).

| | Auto-generated PIN | BYOP |
|---|---|---|
| Who creates the code | Zoom | Your app |
| Format | 6 digits | 1-10 characters, letters and numbers |
| JWT payload | `enable_byop` set to `0` or omitted | `"enable_byop": 1` |
| Last step | Agent enters the PIN | Agent enters the custom PIN |

The auto-generated flow has four steps. The customer clicks "Start Support Session", Zoom creates the PIN and shows it to the customer, the customer shares it with the agent, and the agent enters it to connect.

BYOP needs two changes. The JSON Web Token (JWT) payload must enable the feature, and the custom code must be passed when the session starts:

```javascript
session.start({
  customPinCode: 'MYPIN123',
  sdkToken: token
});
```

According to the guide, BYOP enables three things: integration with existing support ticket systems, the use of case or ticket IDs as PINs, and npm integration for a custom agent UI. The third item matters because the Zoom-hosted agent portal, when embedded as an iframe, cannot be customized. A team that wants its own agent interface has to use npm integration together with BYOP mode.